To learn which prompting approach summarizes legal documents best, the Claude Cookbook's summarization guide from August 7, 2024 runs three candidate prompts through the open source evaluation toolkit Promptfoo. Every result column carries the provider label, the file and the prompt name, as in `[3.5 Sonnet] prompts.py:basic_summarize`, taken from the recorded run of Claude 3.5 Sonnet and Claude 3 Haiku. All three candidates live in `prompts.py`, under the names `basic_summarize`, `guided_legal_summary` and `summarize_long_document`.